Prompt auditing, the removal or repair of text written for another model, improved both cost and accuracy in one Anthropic measurement. The test was a support-desk evaluation of a move from Claude Opus 4.8 to Claude Opus 5. Left unaudited, the old prompts cost more per ticket on Claude Opus 5 at unchanged accuracy. Once audited, they made Claude Opus 5 cheaper than the unaudited version and more accurate, with the gain falling outside the noise.